Two numbers can describe the same incident very differently: how many mismatches were logged, and how many conversations lost their reasoning. For preserved thinking on the Claude API (Claude Haiku 5.5 is one model with it), the second is the useful one, because a stale thinking block keeps failing each time a later request sends it back. Production monitoring should therefore ignore the running count and fire on each conversation's first `prefix_binding_mismatch` entry.